Suppose a harness falls back from Claude Fable 5.1 to an older model and adds a banner to `system` that never gets removed. The older model's turn shows only a model drop, meaning thinking blocks it cannot read were left out. The preserved-thinking prefix check, which requires earlier content to be unchanged, fails later, at the first Fable 5.1 turn following the change. A prompt keyed to the last responding model, or a lasting tool list change, breaks the check the same way. The reported pattern is `system_rerendered`, `tool_set_changed` or `tool_schema_changed`.